The **Models** page lets an Enterprise plan organization turn a model off for everyone, and Claude Tag follows that choice. The model is removed from the lists in Slack, and Claude declines requests to switch to it. If the model turned off is the one a scope's **Model** setting names (a scope being a channel, workspace, or the organization), Claude still starts sessions there on a fallback model that's still on. The first reply's footer names the model that served it. Claude declines only when every fallback is off too.